**Q: We're arguing at work over whether to build an agent or a fixed pipeline with Claude on Vertex AI. Is there a course lesson that compares the two?**

Yes. The "Agents and workflows" module of the Claude Academy course "Claude with Google Cloud's Vertex AI" has a lesson titled "Workflows vs agents". The lessons before it cover each side. Three deal with workflow patterns: parallelization workflows, chaining workflows and routing workflows. Two more follow, "Agents and tools" and "Environment inspection". This is the last of the course's eight topic modules, and its quiz is followed by the final assessment.